**`SendMessage` and the auto mode permission classifier**

`SendMessage` is how a Claude Code session sends messages to other agent sessions. Claude Code 2.1.222, released August 4, 2026, improved auto mode safety around it: messages sent through `SendMessage` began to be evaluated by the permission classifier before dispatch, so the check happens ahead of the message going out.